**Letting installed plugins override deny rules**

Some organizations want plugins installed by their people to be able to override deny rules in Claude Code, along with all else that holds with those rules. Managed settings are the place to say so, in the `pluginConfigs` entry for `cc-plugin-sec-default@builtin`:

```json
{"pluginConfigs": {"cc-plugin-sec-default@builtin": {"options": {"allowModsToOverrideDenyRules": true}}}}
```

Any value other than the literal `true` is not accepted as consent. The key is the `allowModsToOverrideDenyRules` option of the sec-default mod.